Support tickets are piling up for Leila, who leads customer support at a booking company. Before replying, she needs to know whether the outage has been announced publicly, and if it has not, she wants an announcement posted. The company keeps its status pages in Checkly.

Five tools in Checkly MCP, Checkly's official MCP server in the Claude marketplace, deal with status pages and incidents:

```
list-status-pages
get-status-page
list-status-page-incidents
get-status-page-incident
create-status-page-incident
```

Four of them read. `list-status-pages` and `get-status-page` cover the pages, while `list-status-page-incidents` and `get-status-page-incident` cover the incidents on them, which answers Leila's first question. The fifth, `create-status-page-incident`, creates an incident and is the tool for the case where nothing has been posted yet.